**Some of our `org_external_storage_created` records have no name and no user profile. Is the Compliance API dropping data?**

Nothing is being lost, because both fields are optional. The `org_external_storage_created` activity in `GET /v1/compliance/activities` records an organization registering a bucket it owns as External Storage. Its `display_name` is absent when no display name was set.

The `user_profile_id` field works the same way. It holds the tagged ID of the user profile the External Storage is bound to, and it is absent when the storage is not bound to one. Both fields are typed as an optional string or null, so your code should tolerate a missing key as well as a null. Use `external_storage_id` to identify the storage.